A developer building a news-briefing product estimates each briefing's cost from token counts alone. Her agent keeps reaching its spending limit sooner than the spreadsheet predicts.

In Claude Managed Agents (beta, header `managed-agents-2026-04-01`), a session budget is compared against the session's list cost, a running dollar total priced at public list rates. Tokens are only one of its three parts:

- Model tokens, priced at the list price of each model that served them
- Web searches, at $10 USD per 1,000 searches
- Session running time, at $0.08 USD per hour

Suppose a briefing runs 30 searches over half an hour of running time. That adds 30 cents for searches and 4 cents for time before any tokens are counted. She adds both lines to her estimate, then sets `max_list_cost` to cover all three parts.